When manual review shrinks, financial institutions can offer products that are more cost-effective and give customers a better experience, an Anthropic case study says. The people applying see their applications processed faster, and they may gain greater access to financial services, a benefit stated as potential rather than certain. These outcomes are attributed to the risk management tools that Inscribe built with Claude for banks and fintechs.